**Which scripts get killed when a session with async tools runs into its budget?**

In Claude Managed Agents, new calls don't run at the budget, and the server ends the agent's scripts in these cases:

1. A script makes another call after its first budget error.
2. A script had been paused by the server because the agent has a lot of unread output.
3. Only MCP Tasks run on a thread. The server cancels them and ends their scripts.

You can keep the first two kinds by raising or removing the budget before any open call on their thread gets a result. Order matters when a call waits on you: change the budget first and answer the call afterward.